# Worked example: gathering evidence for Claude Code binary bug reports

Priya maintains two Linux servers on which Claude Code fails after installation. Each failure calls for different output in a report at https://github.com/anthropics/claude-code/issues.

**Server A: wrong C library variant.** Claude Code has Linux builds for glibc and for musl, so Priya first identifies the server's libc:

```bash
ldd --version 2>&1 | head -1
```

The line mentions `GLIBC`. That word, or `GNU libc`, indicates glibc, whereas `musl` would indicate musl. The server had received the musl binary, so she removes the installation and reinstalls. Had she preferred a manual download, the manifest at `https://downloads.claude.ai/claude-code-releases/{VERSION}/manifest.json` would lead her to the correct binary. Her GitHub issue contains the output of `ldd --version` and of `ls /lib/libc.musl*`.

**Server B: `Illegal instruction`.** This machine is an ARM server, and Priya suspects an architecture mismatch, meaning the installer fetched a binary for another processor type, such as x86. She runs:

```bash
uname -m
```

The same command works on macOS, and the PowerShell equivalent is `$env:PROCESSOR_ARCHITECTURE`. The result does not match the binary she received, so she files an issue with that output.

`Illegal instruction` has no native-binary workaround, so Priya follows issue #50384 in `anthropics/claude-code` for status. Reports should name the CPU model, which she obtains on Linux with:

```bash
grep -m1 "model name" /proc/cpuinfo
```

On a Mac, the matching command is `sysctl -n machdep.cpu.brand_string`.